A smart home assistant makes sure each spoken command turns into a device action by forcing a function call. Its OpenAI SDK request sets `tool_choice` to `"required"`, and one code path names the lighting function directly. After a switch to a Claude model, these requests fail with a 400 error.

The OpenAI SDK compatibility layer, which lets OpenAI client code call the Claude API, supports `tool_choice` only with limits. Some models return a 400 error when a tool call is forced, whether by `"required"` or by a named function. On those models the value to send is `"auto"`:

```python
tool_choice="auto"
```

That argument goes in the Python `client.chat.completions.create` call. Because `"auto"` does not force a call, the assistant should handle replies without one. The tool definitions can stay, as their `name`, `description` and `parameters` are fully supported.